**One reviewer that works harder than the rest**

Tomás builds firmware for greenhouse sensors. He has a custom code reviewer in Claude Code that should always work at a more thorough level than his everyday chat. So far he has raised the level of the whole session before each review and lowered it afterward, and he often forgets the second step.

His reviewer is a subagent, an assistant with its own context window and system prompt, and a subagent can carry its own effort level. Tomás adds the `effort` field to the reviewer's definition and sets it to the level he wants.

Two things can still override that field: an `effort` parameter that Claude passes for a single invocation (Claude Code v2.1.292 or later), and the `CLAUDE_CODE_EFFORT_LEVEL` environment variable, which outranks both. In v2.1.242 or later, `/tasks` shows the effort level set for the subagent on its row.